Sales Pipeline for GoHighLevel, a MakeBox plugin in the Claude plugin marketplace, is not limited to deals. According to its listing, it comes with all MakeBox tools for GoHighLevel, which amount to more than 700 actions. The listing names contacts, conversations, calendars, workflows, invoices, emails, social posts and AI agents as areas these actions cover, and adds "and more" to show that the list is incomplete.